An admin at an animation studio switched Claude's Slack setup from a handful of named repositories to everything under the studio's GitHub organization. The change log shows an entry, but its lists of added and removed repositories are blank, and the platform engineer assumes nothing happened.

Something did. In Claude Tag, whose API is in beta for Claude Enterprise organizations only, a Bundle can hold an `owner/*` repository entry. When a change adds or removes such an entry, the matching `github_access_changes` item in the `ccr_agent_proxy_profile_updated` Activity Feed event names no repositories that gained or lost write access.

Two other fields tell the story: `access_mode` and `previous_access_mode`. The value `all` stands for `owner/*`. Test them before concluding from empty lists:

```python
if "all" in (item.get("access_mode"), item.get("previous_access_mode")):
    print("owner/* entry involved")
```